A platform engineer at a software vendor has a Python research agent that began as one team's tool. Now many customer organizations are supposed to use it, her company already operates its own cluster, and her group wants to decide for itself how everything runs.

She has reached tier 3 in the Claude Cookbook guide "Hosting your agent" (May 22, 2026), which deploys a Claude Agent SDK agent on Kubernetes in your own cluster. The guide picks this tier for multi-tenant deployments, regulated environments and full control. Kubernetes plus a small gateway takes over all four hosting jobs: starting containers for new work, routing each request to the container that owns the conversation, stopping idle containers and restarting crashed ones, and persisting transcripts. The agent code, container image and HTTP interface stay the same as in the Docker and Modal tiers, so she needs no rewrite.